**List RBAC Group Members (Claude organization API)**

`GET /v1/organizations/rbac_groups/{rbac_group_id}/members` is the List RBAC Group Members endpoint in the Claude platform's organization API. It lists the members of one RBAC Group, a group of Users in a Claude Enterprise tenant. The group is chosen by putting its ID in the `rbac_group_id` segment of the path, ahead of `/members`.

```
GET /v1/organizations/rbac_groups/{rbac_group_id}/members
```